**Which policy covers browser tools in the Claude desktop app's Code tab**

An organization that wants to know what governs the Chrome tools in the Claude desktop app's Code tab should look at its Claude in Chrome policy. On November 9, 2026, Claude Code 2.1.321 brought those tools under it. The change reached beyond the Code tab to any app running Claude Code that provides Claude in Chrome tools.